**Finance is asking whether Anthropic added fees in late 2026. Our live Claude Enterprise cost numbers for December don't match the rows we stored mid-month. What do I tell them?**

Tell them these aren't new charges. On December 22, 2026, Claude Enterprise cost and usage reports, available through the Usage and Cost Analytics API and the Claude Enterprise Analytics API, began showing some costs during the month instead of after it closes. Only the timing moved. As a consequence, totals for November and December 2026 can be higher than in reports you saved earlier. Request both months again, not only December, and replace your saved rows with the new ones.